**Q: If Claude saves the supplier emails to a file, the Claude for Manufacturing skill still requires them to show up in the chat reply, doesn't it?**

Yes. The `supplier-quote-request` skill tells Claude to emit each supplier draft in the reply, and a copy saved to a file does not replace that. Every draft sits between its own delimiters, with an opening line that carries the status and the supplier, and a closing line:

```
=== SUPPLIER EMAIL — SENDABLE — VEND-5133 Example Plating ===
…
=== END ===
```

With several suppliers, the reply contains several such blocks, one each. After emitting them, Claude is instructed to read each block alone and reject it if it holds content a supplier should not see, such as another supplier's name.